No entrant in a chess club's PHP tournament sign-up ever gets flagged as needing a loaner clock. The code decodes Claude's reply and compares the field with the string `'true'`, and that strict comparison never matches.

The request uses structured outputs, which make the reply follow a JSON schema, and the schema declares `needs_clock` as a boolean. In the Claude PHP SDK, a raw-schema reply is JSON text in the `text` property of an `\Anthropic\Messages\TextBlock` inside `$message->content`. Running `json_decode()` on it with `associative: true` produces a PHP array whose values are typed. A string property comes out as a string, such as "Enterprise", and a boolean property comes out as a real `true` or `false`.

```php
$entry = json_decode($textBlock->text, associative: true);

if ($entry['needs_clock'] === true) {
    echo "Reserve a clock\n";
}
```

`$textBlock` is the `TextBlock` picked out of `$message->content`.